An inventory page for a catering company's agent displays each credential container correctly, but clicking one to see the entries inside produces an access failure.

The page's role most likely holds `ListVaults` alone. On Claude Platform on AWS, that IAM action authorizes just `GET /v1/vaults`, the list of Claude Managed Agents vaults, in the same way that `CreateVault` authorizes just `POST /v1/vaults`. Looking inside takes `GetVault`, which covers three routes:

```text
GET /v1/vaults/{id}
GET /v1/vaults/{id}/credentials
GET /v1/vaults/{id}/credentials/{id}
```

Allowing `aws-external-anthropic:GetVault` next to `aws-external-anthropic:ListVaults` makes the drill-down work. Read access to vaults never exposes credential secrets. In AWS CloudTrail, the page's calls show up as Management events, as do all vault and vault credential calls.